**What to run before spending on a Messages replay**

"Is anything broken, and where?" can be answered for free when testing preserved thinking, the Claude API check that ties thinking blocks to earlier history on models like Claude Mythos 5.1. "How many blocks were lost?" needs the `input_transformations` array, which the free route never returns, so that number requires a paid `/v1/messages` replay. The cheapest order is to send the captured conversations in `error` mode to the endpoint that neither bills nor samples, read the 400s, and pay afterwards. That endpoint is `/v1/messages/count_tokens`, which the Python probe reaches through `drop_block_probe.py --count-tokens --mode error`.